Plugins that a person installs in Claude Code may ask for session information, request masking of text and read the engine's mode and rules, but their hooks cannot tamper with those answers where the organizational security default is seated. Session data including `dataRules` is not rewritten, text submitted for masking is neither seen nor altered on return, and engine values stay as they are. State values belonging to a plugin itself simply pass. The events involved are `session.info`, `session.redact` and `state.get` for values under `engine`, and the sec-default mod sends them past the user tier.